A Claude Managed Agents (beta) session that keeps running, has lost its Model Context Protocol (MCP) tools, and opens every turn with an `mcp_connection_failed_error` per server is showing a documented pattern. An agent with two MCP servers would produce two such errors each turn. Existing sessions behave this way once an organization admin turns off the MCP connector in the Claude Console, a setting that Amazon Bedrock does not have.